Two callers with different credentials can receive different tool sets from the same MCP server. Because every request carries its own credentials, filtering the list by principal or scope uses input from that request alone and depends on nothing remembered about the connection. That reasoning is how SEP-2567, the Model Context Protocol proposal created 2026-03-11, permits authorization-based `tools/list` results while forbidding results that vary per-connection or as a side effect of other requests.